**Q: If I switch on Shortened session length for our Claude organization today, does everyone get kicked out at once?**

Not everyone. The outcome depends on how old each session is compared with the maximum duration you select. Sessions older than that duration expire immediately. Other active sessions keep going but expire no later than the selected duration. Anyone whose session expires is directed to sign in again. With a 7-day limit, for example, a session that began ten days ago ends right away, while one that began two days ago continues for now. This behavior applies whether the setting is enabled in an Enterprise organization or a Console account.